**Anatomy of a memory tool error result**

A `tool_result` block is how your handler answers a request from Claude's client-side memory tool on the Claude API, including a request that fails. For a failure, `tool_use_id` matches the original call, `content` carries the error message, and `is_error` is `true`:

```json
{
  "type": "tool_result",
  "tool_use_id": "toolu_01C4D5E6F7G8H9I0J1K2L3M4",
  "content": "Error: The path /memories/notes.txt does not exist",
  "is_error": true
}
```

The memory tool's error-handling patterns are similar to those of the text editor tool.